Once a team has decided that its Claude API application should run on Claude Opus 5.6 instead of a previous Claude version, the next question is where the upgrade is explained. Claude Platform answers with a dedicated document that is not shared with Claude Sonnet 5.6, even though both models carry the version number 5.6. Its title is the Claude Opus 5.6 migration guide. If the team encounters any issues during the migration, it can contact support.